`house-blueprints` is one of the two components of House Blueprints for Minecraft, a plugin in the Claude marketplace. Its description says to use it when someone wants to build something in Minecraft and needs an idea, a design, a blueprint, a layer-by-layer plan, a block or material list, or a schematic for it. A starter house is one example of such a build.